`agentpolicy.yaml` is the settings file of Anthropic's openshell-policy quickstart for Claude Managed Agents on NVIDIA OpenShell. It covers the review mode, the breaker, what each profile (one kind of agent) admits, and the API address that sandboxes reach. The code lives in `src/agentpolicy/`, which implements the prepare, grow, promote, shrink and stop operations. That directory also contains the environment map, the audit collector, the clients for the prover and the gateway, and the Claude reviewer.